**The bucket name you entered isn't available**

An Amazon S3 bucket name that is already taken makes the CloudFormation deploy fail during customer-owned storage setup for Enterprise Frontier Safeguards (EFS, in beta). Recovery has a cleanup part and a restart part. Two things get deleted: the failed stack in AWS and the storage destination in the Claude Console. With those gone, pick a different bucket name and use it to connect a new storage destination.